Which OAuth options can a client choose when it signs people in with Claude, a Beta Service? The response type is `code`, found in `response_types_supported`. The response mode is `query`, found in `response_modes_supported`. Code challenges use `S256`, the lone entry of `code_challenge_methods_supported`. Token requests use `authorization_code` or `refresh_token`, the two entries of `grant_types_supported`. The discovery document that publishes these fields also marks the `iss` parameter of the authorization response as supported, by setting `authorization_response_iss_parameter_supported` to `true`.